Pyvar Liquidity Risk is a plugin in the Claude marketplace on claude.com that offers 40 functions for liquidity-risk work. Its listing sums up the coverage in one line: "40 functions: LCR, NSFR, HQLA, cash flow, ILAAP, intraday, LiqVaR". In that line, LCR is the liquidity coverage ratio, NSFR is the net stable funding ratio, HQLA means high-quality liquid assets, and ILAAP is the internal liquidity adequacy assessment process. The remaining areas are cash flow, intraday liquidity and a measure that the listing calls LiqVaR.